In a person's own collaboration, one loop may run by deliberate choice while the other runs mostly on instinct. The loops in question are the inner one (describing, evaluating, refining) and the outer one (deciding what to hand over and carrying responsibility for the work). Working out which is which is the lesson reflection of "The 4D Framework" in AI Fluency for Creative Work on Claude Academy.